# Traces in the Claude Desktop on 3P telemetry export (beta)

The OpenTelemetry export of Claude Desktop on third-party (3P) carries logs and metrics to the collector named in `otlpEndpoint`. Traces are an optional third signal, and none are sent until `otlpTracesEnabled` is `true`:

```json
{
  "otlpEndpoint": "https://otel-collector.example.com:4318",
  "otlpTracesEnabled": true
}
```

A trace describes one user interaction in a chat, a task, or a Code session. It is made of spans, which cover the model requests and tool executions in that interaction. Any event emitted while a span is running is stamped with the span's `trace_id` and `span_id`.

Traces need no destination of their own. They share `otlpEndpoint` and `otlpProtocol` with the other signals, and the cases in which `grpc` falls back to HTTP apply to them as well. The categories in `otlpContentCapture` that decide what content events hold also decide what spans and span events hold. The configuration above enables no category, so its traces contain only metadata: timing, tool names, durations, and token counts.

On Claude Desktop 1.52386.0 or later, once `otlpEndpoint` is set, `otlpTracesEnabled` is the only switch that matters. If the key is missing or `false`, chats, tasks, and Code sessions export no traces, even where Claude Code's settings on the device, managed settings among them, enable tracing.

Two limits shape how the data can be used. Metrics come without trace context, so trace IDs link traces and events only, and a metric is tied to its session through the `session.id` attribute. The feature also rests on Claude Code's session-tracing beta, and the structure of spans may change while the beta lasts.